**Glossary: parts of an eval report from the claude-api skill**

The `/claude-api build-eval` workflow measures a Claude-powered application and renders the results as `.claude/hillclimb/<flow>/report.html`. These terms describe that file and the tools around it.

**Base directory.** The value printed as "Base directory for this skill" when the claude-api skill loads. It replaces the placeholder in `<base directory>/shared/evals/report`, the folder that holds the report builders.

**Full viewer and lite report.** The two forms the report can take. `build-report.mjs` produces the full viewer, and `build-report-lite.mjs` produces the lite report.

**Variant.** One version of the app under measurement. The first is the baseline.

**Baseline-only report.** The form of the report while the baseline is the single variant on disk. It works purely as an eval viewer, with a per-case table. The full viewer lets the reader click through to transcripts, while the lite report supplies links to trace files.

**Diff drawer.** A panel in the full viewer that opens from a non-baseline row of the Summary table, so it matters only once there is more than one variant. It should show a diff and a rationale. A drawer with nothing in it means that the variant's `change.md` / `change.patch` files are missing.

**Metric panel.** The area above the full viewer's Eval table. A reader should understand it with no one explaining it.

**`label`.** What a cryptic metric id needs so that the metric panel reads cleanly.

**`_state.json`.** One of the two places where display problems like an unreadable metric id are corrected. The other is the `grade` output of the runner, the script that executes the app on each input. Either kind of edit is followed by a rebuild of the report.